**Why the consolidated dataset's schema changes only with a version bump**

New systems are mapped onto one schema by `custom-connector`, and that schema acts as the stable interface for the whole Claude for Manufacturing plugin. An incidental change is therefore ruled out: any alteration has to be deliberate and accompanied by a version bump. The schema covers which tabs exist, which columns they have and which fields are required in the dataset built by `data-consolidate`. It is written down in the contract file `shared/contracts/consolidated-dataset.md`.